**I assumed the only real danger with a subpoena is blowing the deadline. Does claude-for-legal's triage skill see it the same way?**

Not quite. A missed deadline is one of four failure modes that the subpoena-triage skill in claude-for-legal's litigation-legal plugin names. Over-producing is the second, and the skill ties it to privilege waiver and to taking on burden the company should have objected to. Under-producing is the third, which it links to contempt exposure. The fourth is missing the window for a motion to quash. So by the skill's account a company can err by handing over too much as well as too little. The skill answers these risks by classifying the subpoena, analyzing it, and producing a compliance plan with an objections framework.